Delegation, Description, Discernment, and Diligence are the four elements that a small business owner or employee studies when building AI collaboration skills on Claude Academy. Taken together, these four D words are called the 4D Framework. A learner meets them in the resource "AI Fluency for small businesses", which is among the starting points of the "Claude for small business" collection.